The MCP Registry Moderation Policy sets out which Model Context Protocol (MCP) servers get removed from the official MCP Registry, which is in preview. Its maintainers describe the registry as quite permissive. Only four kinds of entry are removed: servers with illegal content, servers with malware, spam, and servers that are completely broken, meaning non-functioning. The general approach is to keep the registry open and leave further moderation to subregistries.